The privacy-legal plugin's `use-case-triage` skill, found in Anthropic's claude-for-legal GitHub repository, sorts data processing activities by whether they need a privacy assessment. It states: "Pseudonymized data is still personal data under GDPR." The statement sits within the skill's handling of the claim "It's anonymized", which it says does not automatically mean that an activity earns the PROCEED classification and can go ahead.